**Q: I've been hunting for `delete` on `client.beta().agents()` for ten minutes. Sessions have one, so agents must too. What am I missing?**

The method does not exist. In the Anthropic Rust SDK, the beta Managed Agents resource `client.beta().agents()` has five methods: `create`, `retrieve`, `update`, `list` and `archive`.

The one to look at is `archive(AgentArchiveParams)`. It sends `POST /v1/agents/{agent_id}/archive`, and awaiting it returns a `BetaManagedAgentsAgent`.

```text
archive(AgentArchiveParams)  POST /v1/agents/{agent_id}/archive  -> BetaManagedAgentsAgent
```

You are right about sessions. Both `client.beta().sessions()` and `client.beta().environments()` offer `delete` as well as `archive`, and agents offer only `archive`.